**Claude for Life Sciences: what it is**

Claude for Life Sciences enhances Claude with specialized capabilities for life sciences researchers and organizations. It connects Claude to the data sources, tools and systems that teams use every day in research and development (R&D), clinical operations and regulatory affairs. Because Claude reaches those systems itself, people do not have to toggle between platforms, and insights can span the entire product lifecycle. The intended result is a faster timeline from discovery through approval, with the rigor and traceability that these workflows demand.